**Can I pin how many tokens Claude Code spends on thinking? And does a value like 500 work?**

`MAX_THINKING_TOKENS` sets a fixed token budget for extended thinking, on models that aren't using adaptive reasoning. A budget of 500 is below the floor: Claude Code keeps the budget between 1,024 tokens and one token less than the request's max output tokens. With the variable unset, it uses that upper limit. `CLAUDE_CODE_MAX_OUTPUT_TOKENS` is the variable to look at for how max output tokens are set.

```bash
export MAX_THINKING_TOKENS=8000
claude
```

Zero is a special case. `MAX_THINKING_TOKENS=0` turns thinking off on the Anthropic API, but only for models that allow thinking to be turned off.